**`WebFetch` and `WebFetch(domain:*)` in the `deny` list (Claude Code)**

A bare `WebFetch` rule (the tool name with no `domain:` part) in Claude Code's `deny` list removes the `WebFetch` tool. It doesn't change which hosts sandboxed commands can reach.

```json
"deny": ["WebFetch"]
```

`WebFetch(domain:*)` in `deny` works another way: Claude Code keeps the tool and refuses each fetch, and sandboxed commands can't reach any host. Its wildcard requires Claude Code v2.1.172 or later to match fetches.